A weather assistant is configured so that Claude must call its forecast tool on every request. Adding a fixed thinking budget (extended thinking, `budget_tokens`) makes the Claude API reject those requests with status 400. Swapping the named tool for `any` doesn't help, because that still forces a call. Only `auto` or `none` in `tool_choice` removes this `invalid_request_error`:

```text
Thinking may not be enabled when tool_choice forces tool use.
```